**What the MCP connector removes from your stack**

The MCP connector takes away one component that a developer would otherwise operate: their own MCP client. It is the Claude Platform feature that connects Claude to remote MCP servers, which are servers that offer tools for calling. Once the connection exists, Claude can call the tools of those remote servers, and the developer runs no MCP client to make that happen.